While reading through the notes that a shipping-rates agent keeps between runs, a developer spots a carrier's API key in plain text inside one of them. She plans to remove the note and move on.

Removing it is half of the job. The notes are memories, the text files in a Claude Managed Agents memory store (public beta), and every mutation to a memory produces an immutable snapshot called a memory version (`memver_...`). The cleanup therefore covers both the memory and its history. She deletes the memory, since its contents are otherwise returned verbatim to later sessions that mount the store. She also redacts the affected memory versions, the snapshots that captured the key.

From then on, the carrier key goes into a vault as an `environment_variable` credential, which is the place for secrets.